Setting up a cache and explaining a miss are separate tasks on Claude Platform, each with its own feature. To learn the reason a Claude API request missed the prompt cache, a developer turns to cache diagnostics at `https://platform.claude.com/docs/en/build-with-claude/cache-diagnostics.md`, checking there for any required beta header. To set up the cache in the first place with `cache_control`, the feature is prompt caching, found at `https://platform.claude.com/docs/en/build-with-claude/prompt-caching.md`.